A backend developer named Chloe notices that her incident agent announces a theory in its first sentence, before working out what happened when. On other runs it overlooks the release that shipped shortly before the errors began.

The SRE / Incident Response Agent breakout in Anthropic's agent-sdk-workshop repository suggests a system prompt line for each habit. To force timeline-first reasoning, she adds:

```text
Always establish a timeline before hypothesizing. What happened, in what order?
```

To bias the agent toward deploys, she adds:

```text
When in doubt, suspect the most recent deploy.
```

Both are things to try in the agent's standing instructions. They suit the breakout's mock checkout incident, where a deploy at 11:42 precedes an error spike at 12:03 and the intended path ends at runbook RB-001 and a rollback recommendation.